One member of Noor's agent team in Claude Code is stuck on a task that depends on a staging server that is down. Her test check keeps refusing to let the task close, so the teammate keeps retrying. She wants it to rest without the task counting as done.

A `TaskCompleted` hook can let the teammate go idle. This event fires when a teammate finishes its turn with in-progress tasks, and a handler that detects the outage can return:

```json
{"continue": false, "stopReason": "Staging server is unavailable"}
```

At the end of a teammate's turn, this makes the teammate go idle with the task still in progress, even if another of her `TaskCompleted` hooks blocks. The `stopReason` text appears in the teammate's transcript.

There is one exception. When the event comes from a `TaskUpdate` call that marks a task as completed, Claude Code ignores `continue: false`.